**Q: Will `/add-commerce-flow` make me re-explain my whole setup every time I add a flow?**

Not if your project's `CLAUDE.md` has a `## Commerce agent decision record`. That record gives the agent's role, the renderer modes, which backend methods are stubs and the v1 index. For a merchant agent it also gives the approval surface and the `require_host_approval` value. The commerce-builder plugin's command tells Claude to confirm only what the new flow changes.

One exception applies: before any `stage_*` tool is wired, such as `stage_price_update`, Claude is to have you restate the approval entries. Without a record, the command has Claude ask whether the flow's systems exist and whether each surface renders its components, then offer to start the record with your answers.